**Q: A colleague told me that test cases for prompt evals have to be written by a person. Is that right?**

Writing them by hand is one of two options. A prompt evaluation dataset, meaning the set of inputs you feed into a prompt to test its performance, can be assembled manually or generated automatically using Claude. The Claude Academy course "Claude with Google Cloud's Vertex AI" names both and then demonstrates the automatic route: a Python function called `generate_dataset()` asks Claude for AWS-related tasks and returns them as a JSON array of objects with a `"task"` property. For automatic generation, the course recommends a faster model like Haiku, because what is being produced is test data rather than production output.